"Maybe the Java version is more finished," suggests a newsroom engineer. Her team's archive assistant reindexes old articles slowly, and Anthropic's sample Python loop for async tools lacks several things they need. Async tools on the Claude Messages API let a slow call be answered with `status: "running"` and completed later.

Switching language won't fill the gaps. The programs in the docs tutorial "Build an async tool loop" omit the same things as the sample Python loop:

- Progress updates from calls that are still running.
- User messages after the first one.
- Recovery from requests that still fail after the SDK's retries.
- The cases for server tools, the MCP connector and programmatic tool calling.
- Settings such as the `thinking` parameter and `fallbacks`.

The team takes the Java program as a base and plans each missing item that the archive assistant needs as its own piece of work.